**Auto mode and Microsoft 365 write tools**

Auto mode lets Claude call write tools of the local Microsoft 365 connector without a prompt: in a task from Claude Desktop 19.39161.1, and in a Code session from 20.12914.0. New Code sessions start in Auto mode by default, even where `autoModeEnabled` was never set. Claude still asks before each call to `outlook_delete_event`, `outlook_respond_to_event`, `outlook_set_vacation`, and the eight send tools, unless `toolPolicy` allows the tool. Administrators who want the prompt for another write tool should configure that before devices update.